One developer looks after all the software for a regional chain of yoga studios. He has a working script that uses the Claude API to tell membership questions from class booking problems, and only a few days to connect it to the help desk. He wants the path with the least building.

Pull-based integration is the easier of the two ways to implement Claude ticket routing. His code would fetch the latest tickets on a schedule and route them at pull time. The other way, push-based, has the ticket system send webhook events to his routing service. It is more web-scalable, but it requires exposing a public endpoint.

He checks that the help desk's APIs let him fetch recent tickets, wraps the script in a service, and sets a schedule that is neither wastefully frequent nor too slow for members.